A privacy impact assessment (PIA) that never gets saved to the configured folder is invisible to the policy sweep in Anthropic's privacy-legal plugin, and nothing in the sweeping skill makes the team save it. A team without saved outputs can still use direct-query mode, which checks a described new practice against the current privacy policy and needs no stored outputs. Both the sweep and the direct query are modes of the `policy-monitor` skill in the claude-for-legal repository.